**Searched by name, repo still missing from Add a repository. And where's the Install GitHub App button?**

Code Review's **Add a repository** dialog, used by Owners and Claude Ship admins setting up Claude Code's Code Review, lists only repositories the Claude GitHub App can access. A repository that doesn't turn up in search needs the app to be given access to it: click **Install GitHub App** and grant access to that repository.

Where the option sits depends on what the dialog shows. With no repositories listed, **Install GitHub App** is a button in the dialog itself. If some repositories are listed, open the dialog's GitHub organization filter menu, and you'll find it at the bottom.